`disabled_features`, which turns off individual add-in features, and the Foundry direct keys are examples of Claude for M365 settings that Anthropic's Microsoft Entra application does not pass from extension attributes. That application carries only eight gateway, Bedrock, and Vertex AI connection keys. Every other key is delivered through the add-in manifest. When one of those keys needs a different value for different users, return it from a bootstrap endpoint, a service that supplies per-user configuration, instead of placing it in the manifest.